Estimators at a construction firm click "Hide" to tidy their list of bid comparisons, and the app archives the session behind each one. The developer only allows the click when the session looks idle, yet some clicks return an error and others wipe out an unfinished comparison.

Both outcomes are possible in Claude Managed Agents (beta) when a dynamic workflow run, the agent's batch of threads for many-piece work, is still open. Whatever status the session reports, the server might refuse an archive or delete with a 400, whose `error.details.error_code` can be `"workflow_run_open"`. It might instead accept the request and end the run.

The refusal is therefore no safety net. Send neither request while the run's work is still wanted. "Hide" can be a flag in the app's own database until each run has sent `workflow_run.status_ended` and the session is `idle`.